Pasting a verification file onto the web server is how the developer of a hiking-trail advisor has shown site ownership to other vendors, and he expects to do the same after moving his homepage and callback to two new domains.

For a Linked billing app, part of the Claude Platform OAuth beta, proof goes through DNS. The Claude Console supplies a TXT record, which he adds wherever the domain's DNS is managed. He then clicks **Check** and looks for the domain to read **Proven**.

Because his app is live, clicking **Save changes** can open **Prove your domain** with several domains named. They're handled one after another: add the record, click **Check**, wait for **Proven**, then click **Next domain** or **Continue**. **Save and send** finishes the change and sends it to review. A DNS change may need up to 48 hours to take effect.